A starting price of $15 a month for each user appears on the Claude marketplace page of a plugin that brings legislation, case law and enforcement actions to Claude. That amount is the point at which plans begin, as stated by the listing itself. The plugin carrying this price is Lawstronaut, whose legal data is served through a Model Context Protocol server named the Lawstronaut MCP.